**Q: Headstart only uses Claude and no other AI models, correct?**

Not quite. Headstart, the AI-native software development company profiled in an Anthropic customer case study, uses multiple AI models. Claude is its default for most coding tasks. The case study points to the release of Claude 3.5 Sonnet as the moment Headstart went all-in on Claude, drawn by what it calls the superior performance and user experience. Co-founder Nicole Hedley put it this way: "When Sonnet 3.5 launched, I once again defaulted to it."